**Q: I always thought changing effort partway through a Claude conversation had to throw away the prompt cache. Is there a way around that?**

Yes: per-message effort. This form of the Claude API's effort setting, which controls how many tokens the model spends, lets an application vary the level between user turns while keeping the cached prefix, the earlier part of the conversation stored by prompt caching.

It fits conversations that mix routine turns with hard ones. Raise effort only for the turns that need it and the cache survives. Your application has to decide which turns count as hard. The feature also has restrictions and rules about when a change takes effect, and settings that turn thinking off may not combine with it, so check those before relying on it.